**Our company card got replaced. Where do I put in the new one for our Claude Team plan?**

Go to Organization settings > Billing. That is where a Claude Team plan's payment method and billing information are updated, and the change has to be made by an organization Owner. If you don't hold the Owner role, ask someone who does to enter the new card.

Pay attention to the billing address while you're dealing with this. On a Claude Team plan, the billing address determines your organization's tax jurisdiction, so it should be accurate.